**What the `@data://` and `@file://` prefixes override**

`@data://` and `@file://` are variants of the `@` file reference, the quoted path that makes the `ant` CLI for the Claude API inline a file's contents into a request field. Each one overrides the CLI's own encoding choice:

| Prefix | Encoding |
| --- | --- |
| `@` | Automatic: the file type is detected, and binary files become base64 |
| `@file://` | Always plain text |
| `@data://` | Always base64 |

Automatic handling is the default, so a reference such as `"@./scan.pdf"` needs neither longer prefix to be encoded as base64.